`STATIC_ELECTRIC_CAR_INSURANCE` holds the electric vehicle product details for the Acme Insurance support chatbot, Anthropic's Python example for the Claude API. The constant is defined in `config.py` alongside `STATIC_CAR_INSURANCE`, which describes standard car policies. Each constant covers one product and encloses its text in `<static_context>` XML tags.

```python
STATIC_ELECTRIC_CAR_INSURANCE = """
<static_context>
Electric Car Insurance:
Our specialized electric car insurance goes beyond traditional auto coverage,
offering tailored protection for your high-tech investment. In addition to standard coverages, we offer:
- Safeguarding expensive battery systems
- Covering home charging equipment
- Adapting to the rapidly evolving world of electric vehicles

Whether you're driving a Rivian, Nissan Leaf, Chevrolet Bolt,
or any other electric vehicle, our knowledgeable agents are ready to craft a policy
that gives you the confidence to enjoy every electron-powered mile.
</static_context>
"""
```